**Q: For ip-legal's FTO triage, I only need to list the countries where we'll sell the product, right?**

Sales markets alone aren't enough. The intake of the `fto-triage` skill, in the ip-legal plugin of Anthropic's claude-for-legal repository, asks where the product will be made, used, sold, offered for sale and imported. The skill's stated reason is that each of these is a separate infringing act under 35 U.S.C. § 271, so the place of manufacture or import belongs in your answer alongside the place of sale.

If you name no jurisdiction, the freedom-to-operate triage defaults to the US. You can also state jurisdiction when invoking the skill:

```
/ip-legal:fto-triage "an on-device speech recognition model for consumer wearables, US launch first"
```